A solo employment lawyer represents a restaurant group on Monday and a software startup on Tuesday, and she wants Claude to stop short of carrying one client's facts into work for the other. The matter-workspace skill in the employment-legal plugin (the Employment Counsel Plugin) of Anthropic's claude-for-legal GitHub repository is written for her situation. A matter workspace keeps one client's or engagement's context separate from every other. The skill creates, lists, switches, closes and detaches these workspaces so that context from one engagement does not leak into another. It describes itself as a "thin file-management layer" and is meant for multi-client practitioners in private practice, whether solo, at a small firm or at a large firm. She runs it as `/employment-legal:matter-workspace`, followed by a subcommand such as `new`, `list` or `switch`.